Whether a response built from someone's own connectors is checked before it appears in a Slack channel is normally that person's decision, made by picking review mode or auto mode. An admin control to make the check mandatory for all members was described as coming, for Enterprise plans. Anthropic announced this planned setting for Claude Tag on September 24, 2026, together with personal connectors in channels.